# Lab notebook: planning fixes for a wrong date in a Claude summary

**Setup.** Our archive project sends scanned ship logs, converted to text, to the Claude API for summaries. One summary lists an arrival date that I can't match to the log. I'm treating it as a possible hallucination: output that is factually incorrect or inconsistent with the context.

**Entry 1, diagnosis.** Plan: chain-of-thought verification. I'll use thinking with `display: "summarized"` on this log and read the `thinking` blocks. They hold summarized reasoning, which can expose faulty logic or a bad assumption, for instance about which voyage a date belongs to.

**Entry 2, length.** This log runs well past 20k tokens. That is the length above which Claude should be asked to pull word-for-word quotes before performing the task, so that the response rests on the actual text. Our prompt skips this. New first step:

```text
Extract word-for-word quotes from the log that mention
departures and arrivals. Then write the summary.
```

**Entry 3, check after writing.** Quotes can also be used at the other end. Claude can verify each claim by finding a supporting quote after it generates the response, and a claim with no quote behind it must be retracted. New last step:

```text
After writing, find a supporting quote for each claim in your
summary. Retract any claim for which you can't find one.
```

**Entry 4, remaining risk.** These changes should reduce hallucinations, but no such technique eliminates them entirely. Dates bound for the published catalog are critical for us, so an archivist keeps validating them against the scans.